Claude Code 2.1.280 does not have a MultiEdit tool. For builds that include one, a MultiEdit call is meant to be split into separate replay steps, one per edit, by Replay Theater, the edit-review mod in the anthropics/claude-code-playground repository. Its authors state that this MultiEdit path has not been tested; they built and tested the mod on 2.1.280.